**Q: I have a few Allium Explorer queries and want to arrange them on a dashboard, then probably change it later. Can the Allium plugin for Claude edit a dashboard too, or only make new ones?**

A: It can do both. The plugin's `dashboard-design` component builds and updates Allium Explorer dashboards, and it does so with `set_dashboard`. Its description says to use it when the user wants a dashboard created, edited or laid out from Explorer queries. Your first request, arranging existing queries on a dashboard, falls under creating and laying out. The later changes fall under editing, which the same component covers.